Groups of 15–20 are the batch size for all API calls once a multi-sector deal digest covers 100+ companies, and at that scale notable deals get depth while minor ones need not be complete. The opposite problem, called stale seeds, shows up when competitor expansion finds very few results for a sector. The seed companies may be too niche, and the fix is to add 2–3 more well-known names and expand again. These rules come from funding-digest, a skill in the partner-built S&P Global plugin in the anthropics/financial-services repository.